**Do Agent Skills work without any tools in the request?**

*I assumed that listing a Skill in my Messages API call was enough. Do I really need to add a tool as well?*

Yes, you need one. Agent Skills plug into the Messages API by way of the code execution tool, and the code execution environment is where a Skill runs. That leads to two requirements: the request's `tools` array must contain the code execution tool, and the model you choose must support that tool. In the Python SDK, the tool argument to `client.messages.create` looks like this:

```python
tools=[{"type": "code_execution_20250825", "name": "code_execution"}]
```

The requirement applies equally to Anthropic's pre-built Skills and to custom Skills that you upload.